A site reliability lead wants the AI in her alerts channel to check evidence before guessing and to mark clearly what it has confirmed. She is unsure how to word the standing request.

Anthropic's "The Claude Tag guide for startups" (November 13, 2026) offers a starter instruction for on-call channels. Claude Tag is used by adding @Claude to a Slack channel, where she can post:

```
@Claude remember for this channel: monitor alerts and immediately triage each one in its own thread. Check for an existing ticket. Query the data first, then theorize, and separate what you verified from what you inferred. If it's real, name the likely root cause with links, tag the owner, and open a draft PR only if the fix is contained. If no action is needed, say so. After each incident, add what you learned to [lessons file].
```

She replaces `[lessons file]` with her team's own file. The instruction limits draft pull requests to contained fixes, and it asks Claude to state explicitly when an alert needs no action.